**`--transform` misses on a single response: what fails and what doesn't**

A `--transform` expression (a GJSON path) that finds nothing in a response body makes the `ant` CLI command fail. This covers commands returning one Claude API resource and list commands run with `--format raw`. The error and the body go to stderr, stdout stays empty, and the exit code is 1.

```bash
ant models retrieve --model-id claude-opus-5-6 --transform no_such_field
```

The failure does not undo anything. By then the request has gone out, so a create or change command still takes effect.